**Listing the permissions granted through Zoom User OAuth**

An app that wants its granted Zoom permissions as an array, such as `['meeting:read', 'user:read', ...]`, can build that list from the token exchange in Zoom User OAuth. These permissions, called scopes, arrive as one string in the response's `scope` field. The OAuth scopes-architecture guide of the Zoom plugin, which is partner-built and part of Anthropic's knowledge-work-plugins repository, breaks the string apart with `scope.split(' ')`:

```javascript
const { access_token, scope } = tokenResponse.data;
console.log('Granted scopes:', scope.split(' '));
```